`request_too_large` is the error, sent with HTTP status 413, that the Message Batches API might return when a batch request is oversized. The limit applies to the total size of the batch request, which must not go past 256 MB. When troubleshooting unexpected behavior from a batch submission, a developer should verify the total against that figure.